The allow-list screen of an inventory vendor offers a hardware wholesaler two boxes: agent IDs or a workspace ID. The wholesaler's reordering job is a multiagent session on Claude Managed Agents that also uses an inline agent.

The screen belongs to registration for workload authorization grants (WAG), the by-request beta that lets agents call an MCP server as themselves. If the developer fills in agent IDs, the list must include every agent that calls the server in the multiagent session. The inline agent needs no entry of its own, because it uses the identity of the session's agent.

If the developer supplies a workspace ID, it should be the ID of the workspace where the sessions run. That choice reaches further: it covers every current and future agent in that workspace, including unrelated ones added later.